**The `claude.googleapis.com` URL for Managed Agents sessions**

`claude.googleapis.com` is the host that accepts the POST request for creating a Claude Managed Agents session (beta) on Google Cloud (Anthropic managed). The path names the Google Cloud project, the location `global` and the workspace, then adds `/invoke`, and the Create Session API path `/v1/sessions` comes after it.

```
https://claude.googleapis.com/v1/projects/$ANTHROPIC_GOOGLE_CLOUD_PROJECT/locations/global/workspaces/$ANTHROPIC_GOOGLE_CLOUD_WORKSPACE_ID/invoke/v1/sessions
```